While planning an interactive fiction game, a developer writes a launch checklist. One item reads "find the setting that lets safety checks stop a reply midway, and decide whether we want it." The game streams dialogue through the Messages API and runs a background world-building job in Managed Agents.

The checklist item needs rewriting, because streaming refusals are always on in both the Messages API and Managed Agents. A streaming refusal happens when a safety classifier stops a response for a possible policy violation while it streams. Both parts of the game therefore need handling from the start. The dialogue code checks for `stop_reason` `"refusal"` at the end of the stream and discards text already shown. The background job checks `stop_reason.type` and `stop_details.type` on the `session.status_idle` event for `"refusal"`. Managed Agents support is in beta on the Claude API and Claude Platform on AWS.